**Reusing one chain-of-thought template on Claude Opus 4.5**

*We have a reasoning template that opens "Think carefully about the contract terms." Thinking is off everywhere. Fine to point it at Claude Opus 4.5 unchanged?*

Reword the opening first. When thinking is off, Claude Opus 4.5 is particularly sensitive to the word "think" and to its variants, so scan the whole template for those forms. Alternatives to try are "consider," "evaluate," and "reason through."

The rest of the chain-of-thought pattern, which has Claude work through the problem before giving an extractable answer, stays the same:

```text
Reason through the contract terms first, then put your final answer in <answer> tags.
```

This advice is specific to Claude Opus 4.5 with thinking off.